**When deleting an external key fails, where do I look for the reason? Is the HTTP status all I get?**

You get more than the status for the endpoint's own errors. The Claude API's Delete External Key endpoint (`DELETE /v1/organizations/external_keys/{external_key_id}`) puts its specific error codes in the response body, as the value of `error.details.error_code`. Two codes are listed for it: `external_key_in_workspace_policy`, with HTTP status 400, and `sandbox_egress_restricted`, with HTTP status 403. Those aren't the only failures possible. Like any method of the Claude API, this endpoint can also return the general HTTP errors, so your error handling should cover those in addition to the two specific codes.